**OKR-aligned roadmap**

An OKR-aligned roadmap, as the roadmap-update skill in Anthropic's Product Management plugin describes it, maps items directly to Objectives and Key Results. It starts with the team's OKRs for the period. Under each Key Result it lists the initiatives that will move that metric, along with each initiative's expected impact. The skill says this creates clear accountability between what is built and what is measured, and it recommends the format for organizations that run on OKRs and for giving every initiative a "why" tied to measurable outcomes.